Lena has inherited a customer management web app from a colleague who left. Reading the code, she finds Zoom's support tool loaded in a frame inside the page and a set of handlers listening for messages from that frame. She wants to know what kind of integration she is looking at.

That shape matches Smart Embed. The `contact-center/web` skill in the partner-built Zoom plugin for Claude, found in Anthropic's knowledge-work-plugins repository, describes Zoom Contact Center Smart Embed as an iframe plus a `postMessage` event contract. It is the third of the skill's three integration modes, alongside a Contact Center App in the Zoom client and an external website embed. The skill's description names "Smart Embed postMessage workflows" among its uses, and its triggers include "contact center smart embed". For details, Lena can follow its link to Zoom's SDK reference at https://developers.zoom.us/docs/contact-center/web/sdk-reference/.